When a web page hangs, people reload it. A developer at a catering company applied the same reflex to her menu-planning plugin: the check on her upload was still running after her 15-minute limit, so she queued the identical files a second time.

Claude Platform's Plugins API calls for a different response. While a version's content scan reads `processing`, the same files should not be uploaded again. The right move is to check the scan on the existing version later, and to act on the new result if it has changed.

Waiting has an end point too. The time limit is her own choice, and 15 minutes is only an example. If the scan is still `processing` after she has reached that limit several times, she should contact support. Her script can count how often the limit has passed and alert her instead of resubmitting.